If you bring your own Amazon S3 bucket as customer-owned storage on Claude Platform, the place to see Anthropic's calls to it is AWS CloudTrail in your AWS account. Finding zero `anthropic_access` events in the Compliance API Activity Feed tells you nothing about the bucket's data. Customer-owned storage currently isn't recorded by the feature behind those events, Access Transparency.